**Setup finished without errors, so I assume I can skip verifying anything and just restart our Claude Enterprise MCP tunnel onto the new cert?**

Run one check first. When an install switches to a certificate authority (CA) that setup added, you confirm that the stored CA signed the stored server certificate before the install serves it. The tool is `openssl verify` from OpenSSL 3. On Docker Compose, run this in the deployment directory on the first host:

```bash
sudo openssl verify -no-CApath -no-CAstore -CAfile data/ca.crt data/tls.crt
```

On Helm, the same verification runs against `ca.crt` and `tls.crt` from the `mcp-tunnel` Secret. An `OK` in the output is your signal to continue. With any other result, stop and revoke nothing. For a research preview tunnel, this applies only on release 3.0.0 or later.